An agent framework that has served a retail client under zero data retention (ZDR) is being reused for a clinic whose Claude API organization has HIPAA readiness. The framework lets slow tools finish in the background, trims old context and ships traces to a monitoring service.

Those three parts map to async tools, context editing and OpenTelemetry export on `/v1/messages`. All are rated ZDR eligible (Legacy and EFS), and none is HIPAA eligible.

- **Async tools:** the ZDR rating holds without a message thread, since threads are not ZDR eligible.
- **Context editing** (`context_management`): tool use clearing and thinking clearing are applied in real time.
- **OpenTelemetry export:** spans have the ZDR eligibility of the feature that produces them, and HIPAA organizations can export metadata.

In the clinic's deployment, protected health information must not go through these non-eligible features.